Freelance developer Akiko named her Claude Code mod `claude-branch`, since it shows the git branch above the prompt, and she is about to send it to a client's engineers. A mod is a plugin whose hooks run on Claude Code events, and its name is the `name` field in the plugin's manifest.

Before sharing any mod, she should run validation on its directory:

```bash
claude plugin validate ./claude-branch
```

With this name the check fails. Validation rejects a manifest `name` that is reserved for Anthropic's own plugins, and a name that starts with `claude-` is one such case. Akiko changes `name` to `git-branch` and runs the command again.

The command needs no session and doesn't run her code: it checks the manifest and statically analyzes the hooks module. Mods need Claude Code v2.1.287 or later.